Noor, a freelance web developer, picks the same model every morning when she opens Claude Code, and she keeps approving the same harmless commands. She wants the tool to remember how she works.

Claude Code settings handle this. Settings are JSON keys that change how Claude Code behaves. They control which model it starts with, what it can run without asking, which files it can't read, how it looks in the terminal, and what an organization enforces.

Claude Code reads these keys from JSON settings files such as `~/.claude/settings.json`, and it looks for them in a few locations. The location matters, because the file a setting is read from decides who the setting applies to. Noor's default model and her own permission rules are personal preferences, so she puts them in `~/.claude/settings.json`, which applies to her in every project on her machine.